A tool offered through the Claude API needs a description of its arguments, and in Go that description can live in struct tags. One tag gives the JSON name and another explains the field:

```go
type GetCoordinatesInput struct {
	Location string `json:"location" jsonschema_description:"The location to look up."`
}
```

Reflecting a value of this type with `jsonschema.Reflector{AllowAdditionalProperties: false, DoNotReference: true}`, from `github.com/invopop/jsonschema`, returns a `schema`. The Anthropic Go SDK receives it as `anthropic.ToolInputSchemaParam{Properties: schema.Properties, Required: schema.Required}`.